An admin of a Claude Team or Enterprise organization may want to look at each request to join, one at a time, before the person becomes a member. Claude has a mode for this in which requesters stay outside the organization until approved and billing begins only on approval, with a new seat bought at that point if none is free. To use it, the admin opens Organization settings > Organization and access and sets New member approval, under User provisioning, to "Require admin approval."